A bootcamp graduate has read that Claude can produce distinctive interfaces without fresh prompt engineering on every request, and he wants to know where to begin. Anthropic's article "Improving frontend design through Skills," dated November 12, 2025, named three resources. For getting started, it pointed developers to Anthropic's frontend design cookbook and to its frontend design plugin in Claude Code, which the article described as new. For developers who want to create their own frontend skills, it pointed to skill-creator. A skill is a document, often markdown, containing instructions, constraints and domain knowledge that Claude loads when a task calls for it. The graduate's choice follows his goal: the cookbook or the Claude Code plugin to start, and skill-creator once he has design rules of his own to encode.